If calling an MCP tool again with identical arguments produces no additional effect, the server can say so with one of the tool annotations, the hints that describe a tool's behavior to clients. The value is a boolean and is false by default. It carries no security guarantee, and a client making a security-critical decision needs more than this hint. The annotation, as listed by the mcp-builder skill's best practices reference in Anthropic's `anthropics/skills` repository, is `idempotentHint`.